Nonprofit staff who want to see a year-end campaign planned with Claude can find a worked example on Claude Academy. The product used throughout that example is Claude Cowork, and the subject is nonprofit marketing done by someone with only five hours a week for it. The tutorial's title is "Plan a year-end campaign with Claude".